**An Admin API key will not update a service account in the Claude API**

If a script tries to edit a service account (a named non-human identity in an organization) with an Admin API key, it is using a credential that the endpoint refuses. What works is an OAuth access token scoped to `org:admin`. You can get one by running `ant auth login --scope org:admin`, or it can come from a workload identity federation rule. This requirement applies to the Claude API's beta Update Service Account endpoint, reached with `POST /v1/organizations/service_accounts/{service_account_id}`.